**Small disagreement on our team. My service dedupes Claude Managed Agents webhooks on the `webhook-id` header, and my coworker's uses the `id` in the JSON body. One of us has a bug, right?**

Neither of you does, provided your coworker reads the top-level `id`. The `webhook-id` header and the body's top-level `id` hold the same value, something like `whe_9d5c1f7e...`. That value identifies the event and not the delivery attempt, so it arrives unchanged on every retry. Both services will therefore spot the same duplicates, and you can standardize on whichever is handier. The one thing worth checking is that the code isn't reading `data.id`, a deprecated nested field that holds the resource's ID and does not identify the event.